Rolling a live conversation back to an older model can cost it its reasoning. After a router or fallback hands a Claude Fable 5.2 conversation to Claude Opus 5.5, later turns proceed without the thinking that Claude Fable 5.2 produced, and Claude Fable 5 is equally unable to read it. Rolling forward from `claude-fable-5` to `claude-fable-5-2` loses nothing, because the newer model reads the older one's reasoning. The content affected by this one-way compatibility is the `thinking` block.